Members of a gym type workouts in free text, and a logging app on Claude Haiku 5.5 makes the model call one tool every time to record sets and reps. When Haiku 5.5 declines an entry, the developer's code swaps the model name to Claude Sonnet 5.5 and resends the identical body, which is not accepted.

The cause is forced tool use, the setting that requires a tool call. Claude Haiku 5.5 accepts it, and Claude Sonnet 5.5 rejects it. A fallback model, the one that takes over a refused request, gives a retry no special treatment and validates it like any other request.

The retry code should therefore drop forced tool use for Sonnet 5.5 and review every other field that depends on the model, including `thinking`, `speed`, `output_config.effort`, async tools and `system` messages inside `messages`.